When starting a new Python project that uploads files for Claude, check the installed SDK version first: it must be 0.124.0 or newer. From there, file calls need no beta opt-in.

```python
client = anthropic.Anthropic()
for f in client.files.list():
    print(f"{f.id}: {f.filename} ({f.size_bytes} bytes)")
```

The Files API has come out of beta, so `client.files` is used as shown, and the older `files-api-2025-04-14` header can be left off. Neither Google Vertex AI nor Amazon Bedrock offers this API.